Consider two end customers of a Claude platform, both losing zero data retention (ZDR). The first shows `active`, but their `data_retention_exemption` feature has been `inactive` for longer than a few minutes. That customer still holds an Enterprise Frontier Safeguards (EFS) approval, and unmarking them would end it, so the platform leaves them marked. The second shows `rejected` in `programs.efs.status`. For that customer, the platform serves them as one without EFS and removes the eligibility mark from their user profile.